Session threads in Claude Managed Agents (beta) come from two places. A multiagent session gives each agent a thread of its own, and a workflow run creates threads as well. Threads and agents do not always pair one to one: the agent on the primary thread (the session-level event stream) can call several copies of one subagent, which produces several threads associated with the same `agent`.